`imagePullSecrets` on Helm and `.env` on Docker Compose are among the places you edit when a Claude Enterprise MCP tunnel stack should use images copied to your own registry. Helm takes your pull Secret under `imagePullSecrets`, plus a `repository` value under both `gateway.image` and `tunnel.client.image`. Images you built for a forward proxy also need `digest` there. Compose takes two variables in `.env`:

```
PROXY_IMAGE=<your copy of the proxy image>
TUNNEL_CLIENT_IMAGE=<your copy of the tunnel client image>
```